**How async tools change the flow of a Claude Managed Agents session**

In Claude Managed Agents, an ordinary tool call holds up the agent until its result arrives. If the agent starts a deploy that runs for several minutes, it can't reply to you or draft a release note until that deploy finishes. Async tools, a beta feature, remove the wait: the agent carries on with other work and responds to your messages while its tool calls run.

The mechanism is indirection. Once a session has async tools, the agent can no longer call its built-in, MCP, or custom tools directly. It writes short scripts that make the calls, and Anthropic's servers run those scripts. All three kinds of tool work this way, and calls to any of them can be in progress while the agent continues.

The script does the waiting that the agent used to do. When a tool finishes, its result goes to the script that made the call, and the agent reads what that script outputs.

The agent still waits at times, and three things end its wait: a script gives output, a script ends, or a message arrives. At that point it can respond, start more scripts, or go back to waiting.

In the deploy example, your app assigns the task and the agent starts a script, which calls the slow deploy tool. Your app sends another message while the tool runs, and the agent replies. Minutes later the tool returns its result to the script, the script gives its output to the agent, and the agent answers your app.